**Q: So with Claude Cowork, I point it at my own folders and apps instead of pasting things into a chat box. Have I understood that correctly?**

A: Yes. Claude Cowork runs in the Claude desktop app and reverses the chat pattern. In chat you bring your work to Claude by uploading a file or pasting text. In Claude Cowork you bring Claude to your work: you point it at a folder on your computer, connect it to the apps you already use, and tell it what you want done. Austin Lau, growth marketing lead at Anthropic, summed it up in his June 3, 2026 article: "you describe an outcome, step away, and come back to finished work."